**Q: New to Ontora. What does "campaign" mean there?**

In Ontora, an interview campaign is a group of interviews around a shared topic. Ontora gathers knowledge from a company's employees through AI-led conversations, and a campaign collects the interviews about one subject into a unit. A team that wanted to understand how one of its processes works, for example, could set up a campaign on that topic and add participants to it. Through the Ontora connector in the Claude marketplace, campaigns can be created, edited, tracked, started, paused and resumed, and starting one can send invitations to participants.